**Getting dollar cost from a tau2-bench run without pricing tokens**

A sweep that compares models on quality per dollar needs a cost for each simulation. With tau2-bench there is no need to multiply token counts by prices, because the cost arrives already calculated in dollars. Anthropic's eval-audit-and-sweep skill, part of the "Picking the Right Model" workshop, points to where it lives: each entry of the `simulations` list in `results.json` has a field named `agent_cost`.